**Shouldn't dropping thinking make requests cheaper?**

*I use `"drop_block"` with Claude Sonnet 5.6 on the Claude API. Fewer thinking blocks means less context, so I expected savings. Is there a downside?*

It can cost more. The beta setting `thinking.block_binding.prefix_mismatch_behavior: "drop_block"` (header `anthropic-beta: thinking-binding-controls-2026-08-01`) discards thinking blocks that fail the preserved-thinking prefix check, and two effects follow.

One concerns output. A model with preserved thinking, such as Claude Sonnet 5.6, can use additional output tokens to work out reasoning that it can't read anymore. The other concerns caching: the prompt cache becomes invalid starting at the first dropped block and for everything after it.

Latency and output quality can be affected as well, so the setting isn't a free way to clear the "bound to a different conversation" error.